**Pre-send checklist for legal-clinic client letters?**

The client-letter skill in Anthropic's claude-for-legal legal-clinic plugin asks you to confirm three things before sending any of its letters:

1. The draft has been reviewed under the supervision protocol set in `~/.claude/plugins/config/claude-for-legal/legal-clinic/CLAUDE.md`, which is queue, flag or lighter-touch.
2. Every internal review label is gone from the client-facing copy. That covers `[AI-ASSISTED DRAFT]` and any `[VERIFY]` or `[FACT NEEDED]` tags.
3. The sign-off conforms to your jurisdiction's student practice rule for correspondence signed by a law student.

The third check matters because the skill's templates use a generic sign-off form, and some jurisdictions require specific forms.